**Claude Opus 4.1 and user profile IDs on Amazon Bedrock**

Claude Opus 4.1 is the one model on Amazon Bedrock that doesn't accept a user profile ID, the value that attributes a request to an end customer. Every other model accepts it. Leave the ID out of Claude Opus 4.1 requests, because a request that carries it can fail with a `400`. Leave it out of batch inference jobs as well. Requests without the ID aren't attributed to an end customer.